Half-finished cleanup of a shell environment can break the `ant` CLI on Claude Models on Google Cloud (Anthropic managed). There's one group of variables where a partial set makes the CLI stop with an error, and where the CLI can prefer them to your Google Cloud settings. Make sure none is set before running `ant`. The group is Anthropic's federation variables: `ANTHROPIC_ORGANIZATION_ID`, `ANTHROPIC_SERVICE_ACCOUNT_ID`, `ANTHROPIC_FEDERATION_RULE_ID`, `ANTHROPIC_IDENTITY_TOKEN`, and `ANTHROPIC_IDENTITY_TOKEN_FILE`.